**Project Bootstrap agent (RevenueCat plugin)**

Project Bootstrap is one of three specialized agents in the RevenueCat plugin for Claude Code. It automates full setup of a RevenueCat in-app purchase project from scratch. The user tells it their platforms and monetization model, and the agent creates apps, products, entitlements, and offerings in the correct dependency order. A prompt such as "help me set up RevenueCat from scratch" launches it.